A university lab still runs an old Claude Code build on a shared analysis server. Ingrid, who maintains it, resumed a paused `claude -p` session with a message while the lab's database MCP server was down. Claude replied, and the paused query was gone once the server returned.

This is the behavior of Claude Code versions before v2.1.319. The query was a deferred call, paused by a `PreToolUse` hook returning `"defer"`. When a prompt arrived while that call's tool was unavailable, those versions answered it without the tool's result and dropped the call. On them, the fix is to send a new prompt once the tool is available.

From v2.1.319, the call stays pending: the prompt doesn't reach Claude and the run exits with code 1 until the tool is available again or the call is dropped with `CLAUDE_CODE_DROP_UNAVAILABLE_DEFERRED_TOOL` set to `1`.